A monitoring dashboard at a garden-center chain scrapes unauthenticated health and metrics pages from the service that gives Claude stock-reorder tools. The developer wonders whether those pages can share the tools' port.

They can't when the service sits behind an MCP tunnel in Claude Enterprise. A route, the tunnel proxy's forwarding target for an MCP (Model Context Protocol) server, exposes each path on its internal host and port, so every path there should require authentication.

Endpoints that must work without authentication are placed by kind. An OAuth metadata, token, or registration endpoint may remain open on the route's port. Everything else, including health, metrics, or an MCP server that has no sign-in, belongs on a port with no route. The developer moves both pages to a second, unrouted port and points the dashboard at it.